Volunteers or nonprofit foundations often maintain open-source projects, and Anthropic says they may not have the resources or staff to defend those projects comprehensively. Its response on August 21, 2026 was $35 million in Claude credits for organizations that help maintainers secure their software. To find out what works and scales best, Anthropic began with a few larger pilot grants, promising information on the first recipients in the coming weeks. The program is the Defender Advantage Fund, abbreviated 0xDAF.